**Picking up the latest Claude Code conversation in a directory**

Returning to the last conversation held in a folder requires no lookup in Claude Code. From that directory, running `claude -c` continues whichever conversation there is most recent. To send a follow-up to the same conversation via the SDK, add `-p` and the query text:

```bash
claude -c -p "Check for type errors"
```

The general shape of that combined command is `claude -c -p "query"`, where the quoted part is the new request.